Someone using a cooking assistant asks to convert stones to pounds, a pair that the converter behind it doesn't know. The developer's function currently answers with an ordinary-looking text result, so nothing marks the call as failed. Custom tools in the Claude Agent SDK have an error flag for unsupported input. The handler returns a descriptive text message with `"is_error": True` in Python or `isError: true` in TypeScript, so Claude can tell the user what went wrong rather than treating the failure as a normal result. In Python, where `fn` is the conversion function looked up for the pair:

```python
if not fn:
    return {
        "content": [
            {
                "type": "text",
                "text": f"Unsupported conversion: {args['from_unit']} to {args['to_unit']}",
            }
        ],
        "is_error": True,
    }
```

The error result doesn't stop the agent loop. Claude can retry, try a different tool, or explain the failure.